# Lint rules for model IDs in a Claude Platform on AWS repository

These rules describe a check that a team could run over configuration files that set the `model` value for Claude Platform on AWS.

**Rule 1: reject ARNs.** A Bedrock-style ARN is never a model ID on this platform.

**Rule 2: reject the `anthropic.` prefix.** The ID is the same string that the first-party Claude API uses, for example `claude-sonnet-5-6`.

**Rule 3: accept only offered models.**

| Family | Accepted IDs |
| --- | --- |
| Claude Fable | `claude-fable-5-2`, `claude-fable-5-1`, `claude-fable-5` |
| Claude Opus | `claude-opus-5-6`, `claude-opus-5-5`, `claude-opus-5`, `claude-opus-4-8`, `claude-opus-4-7`, `claude-opus-4-6`, `claude-opus-4-5` |
| Claude Sonnet | `claude-sonnet-5-6`, `claude-sonnet-5-5`, `claude-sonnet-5`, `claude-sonnet-4-6` |
| Claude Haiku | `claude-haiku-5-5`, `claude-haiku-4-5` |

Version numbers differ by family. Claude Sonnet has a 5.6 and Claude Haiku does not, so an ID can't be built by pairing any family with any version.

**Rule 4: warn on deprecated models.** Claude Opus 4.5 (`claude-opus-4-5`) is available but deprecated. The warning should direct the reader to the first-party Claude API's lifecycle schedule, because Claude Platform on AWS takes its deprecation and retirement dates from that schedule.

**Suggested fix for Rule 4.** Claude Code can move the project to a newer model with this command:

```text
/claude-api migrate this project to the latest Claude Opus model
```

**Sharing the list.** A repository that also calls the first-party Claude API needs no translation table for these sixteen IDs, since they are identical on both platforms.